A developer-tools specialist rolled out an AI coding assistant a month ago and has two questions to answer: are people opening it, and do they keep the changes it proposes? Claude Code emits a telemetry metric for each, as described in the Claude Code ROI guide in the `anthropics/claude-code-monitoring-guide` repository.

`claude_code.session.count` measures the number of command-line (CLI) sessions started, and it serves to track overall tool adoption and usage frequency. `claude_code.code_edit_tool.decision` measures code editing tool permission decisions, and it serves to monitor how often developers accept or reject suggested changes.

The guide's sample calculation turns the second metric into an acceptance rate for each developer:

```
acceptanceRates = sum(claude_code.code_edit_tool.decision{decision="accept"}) by (developerId) /
                 count(claude_code.code_edit_tool.decision) by (developerId)
```